A **Turn on** button is shown on claude.ai's Security posture page while the page is off, but only to members allowed to turn it off and on: an Owner, a Primary owner, or a member whose custom role has **Owner access**. Members whose only access comes from the **Security posture** row of a custom role (**Can view** or **Can manage**) get a notice in its place. The notice says to ask an organization owner, though any member in the first group can restore the page.